A hospital administrator, Ruth, receives a briefing with a firm recommendation. Before committing budget, she wants to know whether it rests on solid, checked data or on a few early reports.

The executive-briefing skill in Anthropic's claude-agent-sdk-demos repository, which turns research findings into executive-ready briefings, tells Claude to always indicate a confidence level. It defines three labels by the quality of the evidence:

- **HIGH CONFIDENCE**: multiple reliable sources and verified data.
- **MEDIUM CONFIDENCE**: good sources, but some gaps.
- **LOW CONFIDENCE**: limited data or emerging information.

The instruction says "always", so the label is meant to appear whether the evidence is strong or thin. If Ruth sees LOW CONFIDENCE, she knows the data is limited or the information still emerging. MEDIUM CONFIDENCE tells her that the sources are good but leave some gaps.